**Questions and answers on writing money in the Small Business plugin**

These answers reflect the currency and locale rule of the Small Business plugin, in Anthropic's knowledge-work-plugins repository. The rule reaches every skill that emits an amount, a prose date or a period.

*Why can't a skill write `$`, `£` or `€` on its own?*
The rule gives two reasons. A bare symbol is ambiguous across four dollar currencies, and it renders wrong in a mono column. Every emitted amount therefore takes an ISO currency code prefix, as in `GBP 1,240`, `AUD 18,400` or `USD 0.50`.

*Does that hold for rounded figures?*
Yes. Abbreviations keep the code, so they read `GBP 43k` or `AUD 1.2m`.

*What about spreadsheets?*
The number format uses the code in place of the symbol: `"GBP "#,##0.00` replaces `$#,##0.00`. Showing negative values in red still applies.

*Should a cut-off of 25 be converted from dollars for a business outside the US?*
No. The values `0.50`, `25` and `200` are the plugin's rounding and attention cut-offs, written as numbers in whatever currency the business invoices in and not as USD figures. The rule calls them judgment lines rather than legal ones, so no conversion is needed.

*The reference files are full of USD figures. Do they break the rule?*
They do not. The hundreds of illustrative figures written like `USD 1,240` show shape and tone and are not output, so they may remain in USD. What the rule controls is the material a skill emits for a real business, and that assumes dollars only when the business context says the business is in the US.

*Which currency should a new example use?*
Any currency is allowed, and a mix across the plugin is mildly preferable.